**Q: Doing lesson 38 of AI Fluency for Scientists. What do I type, and what should come back?**

In that exercise from the Claude Academy beta course, you open a new chat in Claude, turn memory off for that chat only if it's on, and send this prompt:

```
Run my benchmark.
```

The expected response is a table of five items, each marked pass or fail. Claude should produce it with no questions first. The benchmark is the five-task test you build in the course to show whether a new model is better at your work. You then send the same prompt in a second new chat, with memory off there too, and compare the tables.